**Modal is configured. How do I deploy the cookbook agent and send it a prompt?**

This is the Claude Agent SDK research agent from the Claude Cookbook recipe "Hosting your agent". Just need the commands and what comes back.

**Answer:** Run the deploy script, which prints the sandbox ID, the public URL and the bearer token:

```bash
python hosting/modal/modal_app.py
```

Put the URL in `MODAL_URL` and the token in `MODAL_TOKEN`, then post to a session:

```bash
curl -N -s -X POST "$MODAL_URL/sessions/demo-1/messages" \
  -H "Authorization: Bearer $MODAL_TOKEN" \
  -H 'Content-Type: application/json' \
  -d '{"prompt":"Give me a one-sentence summary of the Claude Agent SDK."}'
```

The reply is a stream of `event: message` events, each carrying an SDK message in its `data:` line, and it finishes with `event: done`. Since the URL is public and only the token gates it, avoid sharing both.